**MCP connector versus skill for live data**

An MCP connector is what provides Claude with live data from another service. A skill, which is a folder with a `SKILL.md` file of instructions that Claude loads for matching tasks, plays a different part. It can tell Claude how to use a connector, for instance which labels a team applies in its issue tracker, but it cannot reach the service itself. Writing a custom skill is therefore not a way to get live data into Claude.